Every Monday at 9am, Claude Cowork can look for a new Workday export and, if one is present, reconcile it with the FY26 plan and payroll register using your saved `/headcount-recon` skill, writing the by-cost-center result to the same folder. Claude reaches a local folder only while the computer is on and awake and the Claude desktop app is open. This request creates the scheduled task:

```
Set up a scheduled task for every Monday at 9am: if a new Workday export is in FY26-Close/Headcount, run /headcount-recon on that export, the FY26 plan, and the payroll register, and write the by-cost-center recon there.
```